**Seeing which variables and state a Claude Code mod touches**

To find out which environment variables a Claude Code mod reads or sets through `$.env`, or which values it reads or writes through `$.state`, you don't have to run it. Both belong to `$`, the mods API that hooks receive in Claude Code v2.1.287 or later. Run `claude plugin validate` on the mod's directory in your shell. Environment variable use can show up on the `env reads:` and `env writes:` lines, while `$.state` use is reported under `state reads:` and `state writes:`.